**Can the sign-in page go through the MCP tunnel too?**

*New to this. I added a tunnel route for our OAuth server in Claude Enterprise. In Tunnel OAuth configuration, should Authorization endpoint use the tunnel address?*

It can't. The **Authorization endpoint** field of that connector setting doesn't allow a URL under `tunnel.anthropic.com`. A member's browser is what loads the sign-in page, and a tunnel hostname accepts connections only from Claude.

Enter the `https://` sign-in URL with the host and port that members' browsers actually use, for example `https://sso.example.corp/authorize`. The address can be public or on your corporate network. If it's on the corporate network, the member's device has to be on that network to sign in.